# Agent teams in Claude Code: structure and purpose

An agent team is a group of Claude Code instances that work on a problem together. One session takes the role of team lead: it coordinates the work, assigns tasks and synthesizes the results. The other instances are teammates. Each teammate works independently in its own context window and communicates directly with the other teammates. The person running the team can also talk to any teammate without routing the message through the lead.

Subagents, the other way to parallelize work in Claude Code, are organized differently. A subagent also has its own context window, but it returns a result to its caller, and the main agent manages all of the work. One exception softens this picture: subagents that Claude named when it spawned them can message each other. Teammates, in contrast, are fully independent and coordinate themselves through messages, plus a shared task list for agents that have the Task tools.

This structure pays off when exploring in parallel adds real value. Four kinds of work stand out:

- **Research and review**, where teammates study different aspects of a problem at once and then share and challenge each other's findings.
- **New modules or features**, where each teammate owns a separate piece and avoids stepping on the others.
- **Debugging with competing hypotheses**, where theories are tested side by side so the team converges on the answer faster.
- **Cross-layer changes** across frontend, backend and tests, with a different owner for each.

Agent teams are an experimental feature, and Claude Code ships with them disabled. They have known limitations in three areas: session resumption, task coordination and shutdown behavior.